The gotchas file of the outreach-composer skill, in Anthropic's small-business plugin, shows the invented-result mistake through a pair of sample sentences. The bad one reads: "We've helped dozens of property managers reduce HVAC spend by up to 30%." The file then asks where the 30% came from and answers, "Nowhere." The good one names a single sample customer and states a concrete before-and-after outcome: "Corwin & Bay went from 9 separate contracts to 1 last year, came out 14% cheaper." Both lines are illustrative sample text for outreach emails.